**Isn't one model turn per tool call just how tool use has to work?**

*My agent looks up a customer, then each order, then each shipment. I'd accepted the back-and-forth as unavoidable.*

That describes standard tool use in the Claude API, and there is an alternative. In the standard pattern, each call is a round trip: Claude calls a tool, the result lands in its context, Claude reasons, and then it issues the next call. Along a chain like yours, latency and tokens accumulate, largely on intermediate data that is never needed again.

Programmatic tool calling targets that cost. Claude composes the calls into a single script, which runs in the code execution container. Tool results go to the running script, and only its final output returns to Claude.